**Q: What exactly does the `apply` skill change in my project during LaunchDarkly SDK setup? Will it touch secrets unasked?**

The apply skill in the LaunchDarkly plugin for Claude carries out LaunchDarkly SDK onboarding in four steps. It installs the dependency, or a dual-SDK pair. It configures env and secrets, and its description says it does this with consent, so that step is meant to have your agreement. It adds init at the entrypoint or entrypoints. Finally, it verifies that the code compiles. Within the onboarding flow, apply is nested under sdk-install, and the step that comes next is run.